A print shop chain's developer is designing the parser for a service that reviews staff requests to Claude. Employees attach PDF proofs and product photos, so he has reserved code paths for decoding binaries and for reading the system prompt.

Neither path will get any input from prompt or tool call frames. In Inference hooks, a Claude Enterprise feature, those frames are what Anthropic sends the AI security server, the organization's HTTPS service that returns allow or deny verdicts, for prompts and tool calls. They show message text, tool calls and their results, and text extracted from attachments. They never hold system prompts, raw file bytes or raw image bytes.

His rules should work on text, such as the wording extracted from a proof. A whole file appears only in a file frame, part of the beta file checks, and only if an Owner turns on **Send file content**.